**Monitoring that only reads events misses model substitutions**

Monitoring code that watches only events from a self-hosted Claude Managed Agents server cannot tell when a substitute Claude model has answered a request declined by a safety classifier, since no event is emitted for it. The evidence is on the session. Retrieve it, and when the newest reply came from the substitute, the session carries that model's ID where the agent's own would normally be. A mismatch of this kind indicates model fallback, a feature of the `anthropic` provider.